Organization owners in Claude for government handle the second step of seat distribution. First a tenant administrator allocates seats from a billing account's pool to the organization. The owners then assign seat tiers, the categories that every seat belongs to, to the organization's users. They can make the assignment for an individual user or for a directory group.